A build engineer at a robotics firm operates Claude Code's self-hosted runner on company machines. He wants to know which sessions are still fetching repositories the old way, and his home-made answer so far has been comparing launch scripts by hand.

The runner's own output covers this since Claude Code 2.1.267. That release, dated September 9, 2026, changed the self-hosted runner's `--use-anthropic-git-proxy` flag in two ways. First, the flag began to be reported to the server when the runner registers. Second, the runner started printing a warning for each session that still clones through the legacy git proxy. On 2.1.267 or later, he can read the runner's output and treat each such warning as one session that still depends on the legacy git proxy.